**The error `message` for rejected prefill requests**

The `message` in a Claude API 400 error states what caused the rejection of a prefill request. A prefill is an `assistant` message placed last in `messages`. On Claude 4.5 and earlier models, which accept prefills unless retired, two mistakes produce a 400: ending the prefill with whitespace, and sending it in a request that also sets `output_config.format` (structured outputs). In each case, the `message` names the cause.